**Blocking path traversal and sensitive files**

Two substrings in a file path should make a Claude Code command hook refuse the operation: `..`, which signals path traversal, and `.env`, which marks a sensitive file. The hook gets the path with `jq -r '.tool_input.file_path'`, tests it, sends a deny decision to stderr and exits with code 2, the blocking error code.

```bash
if [[ "$file_path" == *".."* ]]; then
  echo '{"decision": "deny", "reason": "Path traversal detected"}' >&2
  exit 2
fi
```

The hook-development skill in Anthropic's plugin-dev toolkit calls this Path Safety and offers `examples/validate-write.sh` and `examples/validate-bash.sh` as full scripts.